**Q: I set my virtual mic as the external audio source in the Zoom Video SDK for Windows and nobody hears anything. Registering the source should be enough to get audio flowing, shouldn't it?**

No, registration alone does not start anything. After `setExternalAudioSource()` you must also call `startAudio()` on the audio helper, the `IZoomVideoSDKAudioHelper` returned by `sdk->getAudioHelper()`. That call triggers your virtual mic's `onMicStartSend` callback.

```cpp
audioHelper->setExternalAudioSource(virtualMic);
audioHelper->startAudio();  // Required!
```

The Zoom plugin's "Send Raw Audio" example (anthropics/knowledge-work-plugins) names this omission as the cause of "No Audio Output". In that example, `onMicStartSend` is where the `VirtualMic` class opens its audio file and launches the thread that sends audio, so without the call no sending begins.